**Q: Which env vars are mandatory for the Zoom UI Toolkit?**

There are two, according to the ui-toolkit skill of the partner-built Zoom plugin in Anthropic's knowledge-work-plugins GitHub repository. That plugin helps Claude plan, build and debug Zoom integrations, and its list of standard `.env` keys for the Zoom UI Toolkit (Video SDK) marks these as required:

- `ZOOM_VIDEO_SDK_KEY` is the Video SDK identity used for token generation.
- `ZOOM_VIDEO_SDK_SECRET` is used for server-side token/signature generation.

The list holds a third key, `ZOOM_UI_TOOLKIT_BASE_URL`, but it is optional. Both required keys serve token generation: the key supplies the identity, and the secret is used on the server.